Which parts of the portal visit can an admin skip when the company has been through some of this before? For Amazon Bedrock zero data retention (ZDR) setup, an open session doesn't waive signing in to the selected organization, and an earlier link doesn't waive linking the AWS account (answer **Customer use** if the Verification Portal asks). Prior acceptance does count: linking is then enough. That exception covers the **Platform Zero Data Retention terms**. When the portal doesn't display them, contact your Anthropic account team.